Reviewing a pull request can be automated by giving the changes to several specialized agents at once, with every finding they produce receiving a confidence score. The agents run in parallel, and each looks at the code from its own angle. This combination of parallel agents and confidence-based scoring is the design of Code Review, a plugin that appears in the Claude marketplace on claude.com.